**Q: I'm new to terminals. The Claude Code installer seems to have finished, but how can I tell whether it actually worked?**

Open a new terminal window after the installer finishes, then run:

```bash
claude --version
```

A working Claude Code installation responds by printing a version number.

If you instead see `command not found` or `not recognized` for `claude`, verify your PATH, the list of directories your shell searches when you type a command name. Other failures have other fixes. An error such as `syntax error near unexpected token '<'` or a `403` is handled through Claude Code's installation troubleshooting guide, which matches errors to fixes and lists alternative install methods.